Late delivery is possible for any activity in the Compliance API Activity Feed, and it affects how you schedule Security posture alerts. If each run selected activities by `created_at`, one that showed up after the run covering its creation time could go unexamined. Selecting by the moment your SIEM (security information and event management) system stored it, starting from the last completed run, avoids that gap. You will not see this range in Anthropic's sample queries; apply it yourself, except where a rule says otherwise, using `stored_at`.